Under multiagent orchestration, the agent of a Claude Managed Agents session has help available. It can pass work to other agents, either as subagents or in workflows, and it can consult an advisor model. Dynamic workflows are one part of this feature. A dynamic workflow is a program written by the agent itself, and the program runs many agents in the background and combines the results they produce.